Building a Meta campaign from a conversation involves several object types, and one Claude marketplace plugin names a tool for each. A campaign matches `create_meta_campaign`, an ad set `create_meta_adset`, ads `create_meta_ads`, ad creatives `create_meta_adcreatives`, and a custom audience `create_meta_custom_audience`. Reach estimation has its own tool, `estimate_meta_reach`. These six names appear in the tool list of Lena by Extuitive.